**We have a `claude -p` job using a self-paced `/loop`. It's been running far longer than 10 minutes. Wasn't there supposed to be a cap?**

The 10-minute cap on background work doesn't end a self-paced loop. With the default `--input-format text`, Claude Code waits for every self-paced `/loop` wakeup that Claude schedules, and wakeups carry on until the loop ends, even beyond 10 minutes.

While a wakeup is pending, other background work can also continue past the default cap. To limit that other work, set `CLAUDE_CODE_PRINT_BG_WAIT_CEILING_MS` explicitly rather than relying on the default. For 10 minutes:

```bash
CLAUDE_CODE_PRINT_BG_WAIT_CEILING_MS=600000 claude -p "<prompt>"
```